Each morning an analyst opens a queue too long to finish, picks the alerts that look worst, and hopes the rest are harmless. He asks whether any vendor claims to remove that gamble, and whether it trusts its own product.

Shachar Hirshberg, co-founder and CEO of Artemis, speaks to both points in Anthropic's case study of the Claude-based security platform. "The investigation backlog for our customers didn't shrink. It disappeared," he says. He describes helping customers go "from triaging a fraction of alerts, hoping the ones we skipped were benign, to having every single alert investigated with the same analytical rigor." On the second question, Hirshberg adds: "We also use Artemis internally to protect the company." These are the CEO's own claims about customer results.